convertfile-conversions is a component of the Convertfile plugin in the Claude marketplace. It converts a picture, a sound or a text file with Convertfile. It also answers what a file format is and how a conversion goes, covering what the conversion keeps and loses, the settings, and whether it is free.